**Looking up flags, history and experiment results through Claude**

Finding a Statsig resource by name, reviewing targeting, going through configuration history, and pulling whichever experiment results are available are all tasks that can be done from Claude. Inspection covers metrics, dynamic configs, experiments, and feature flags in the connected project. The plugin that provides these lookups, according to its Claude marketplace listing, is the Statsig connector, which operates with the project access a user has authorized.